"The path to an AI-native SDLC" (Anthropic, December 17, 2026) makes telemetry its third prerequisite: Claude Code sessions export telemetry to a system the organization already monitors. With that in place, the organization can see usage, cost and tool failures for each team. According to the authors, this data helps identify bottlenecks, build the business case and quickly catch technical issues.